Makebox Ghl is the connector included in AI Agents for GoHighLevel, a MakeBox plugin listed in the Claude plugin marketplace. It connects to `mcp.makebox.ai`. The connector appears in the plugin's "What's included" list alongside eight skills for creating, reviewing, configuring and switching GoHighLevel AI agents and for working with other parts of GoHighLevel.